**Claude Tag Google connector: behavior in new threads**

The Claude Tag Google connector, which lets Claude read Google Drive, Google Calendar, or Gmail using its own credential, is picked up automatically by new threads. In any channel where the connector is on, a thread started fresh has access to the service without anyone taking an extra step. Threads that already existed work differently: there, a member asks Claude to use the service by name.